A strategy vice president reviews a target profile and finds that the part about how the company would fit his business is only a list of other companies' names. He wants to know what standard that part should meet.

The tear-sheet skill in the S&P Global plugin (anthropics/financial-services) sets one in Content Quality Rule 13: "Synthesis sections are the differentiator." It names four such sections: Strategic Fit Analysis, Integration Considerations, Conversation Starters and Business Overview paragraphs. According to the skill, these are where a tear sheet, its one-to-two page company profile, earns its value.

The rule requires analytical reasoning that connects data points into a narrative, and it states that listing company names without context is not synthesis. By that measure the draft on the vice president's desk falls short until its data points are tied together with reasoning.